Whether to retry after a worktree problem stops Claude Code at startup depends on the value that the TypeScript Agent SDK (v0.3.274 or later) puts in the result's `startup_failure_reason` field. If the session's worktree could not be verified at that moment, another attempt may work, and the value is `worktree_unverified`. If the worktree did not pass its safety checks, or the resume was started from within it, read `errors` to learn whether repeating the resume proceeds without the worktree. That case is `worktree_resume_refused`.